Daily restarts of Anthropic's test selection service caused it to fall gradually further behind. When it lagged by more than an hour, which happened several times, the listener (the component recording test results) missed many job results. Sachin Malhotra stressed in September 2026 that continuous integration (CI) still ran on those pull requests and that no untested code was pushed to production. The selector, which picks tests, was working from stale data, and that mostly meant running tests that were already very flaky or widely failing.